**Engines that outrun the time limit after an out-of-memory kill**

On a host for Claude Desktop SSH remote sessions, a Claude Code engine that is partway through a turn can keep working to the end of that turn with no time limit enforced, while an idle engine quits in a matter of seconds. Both behaviors follow an event such as the host exhausting its memory, in which the process that applies the no-connection limit is killed outright. That process is Claude Desktop's remote server.